A graduate student on an Ultra plan had a half-finished literature review running in the Claude Desktop app since September, plus a weekly recurring job he had set up on the same machine. After hearing that work was moving to Anthropic's servers, he worried about both.

The Claude Cowork change of October 6, 2026, which applied to Pro, Max, and Ultra plans, treated them differently. Tasks started on the computer before that date stayed there and could be worked on until they were done. Each one showed a banner saying it runs only on this computer, so he continues the review on that machine. Scheduled tasks created on the computer, such as his weekly job, moved to the cloud automatically, with nothing for him to set up. New tasks and new scheduled tasks ran in the cloud from then on.